The path `client.beta.messages.tool_runner(...)` includes `beta`, because the Anthropic Python SDK keeps its tool runner, which handles tool calls automatically, in the beta namespace. The call takes `max_tokens`, `model`, `messages` and `tools`. A function decorated with `@beta_tool` goes straight into the `tools` list, as `get_weather` does here.

```python
from anthropic import Anthropic, beta_tool

client = Anthropic()


@beta_tool
def get_weather(location: str) -> str:
    """Get the weather for a given location."""
    return "Sunny"


runner = client.beta.messages.tool_runner(
    max_tokens=1024,
    model="claude-opus-5-6",
    tools=[get_weather],
    messages=[{"role": "user", "content": "What is the weather in SF?"}],
)
```